Mei is drawing small camera and microphone icons beside each name in a Linux study-group app and needs to know what state she can display. In the Zoom Video SDK for Linux, `ZoomVideoSDKVideoStatus` has two bools, `isOn` and `hasSource`. `ZoomVideoSDKAudioStatus` has the bools `isMuted` and `isAudioConnected`, plus `audioType` of type `ZoomVideoSDKAudioType`, so muted and connected are separate states she can show. She also reads `VideoSourceCapability`, which holds `width`, `height` and `frame`. Despite its name, `frame` is the FPS (frames per second). These structs are defined in the Linux API reference of the partner-built Zoom plugin for Claude.

```cpp
void show(const ZoomVideoSDKVideoStatus& v,
          const ZoomVideoSDKAudioStatus& a,
          const VideoSourceCapability& cap) {
    bool cameraOn = v.isOn;
    bool muted = a.isMuted;
    bool connected = a.isAudioConnected;
    unsigned int fps = cap.frame;  // FPS
}
```